The standing-run report is what the crm-autopilot skill in Anthropic's small-business plugin produces at the end of a scheduled CRM sweep. It leads with a "Needs you" section, followed by "Logged automatically", "Proposed field updates" and "No next step set". The report never opens with a list of everything logged, because the skill says that reads as noise and trains the owner to skip it.